The zoom-video-sdk-react-native skill, part of the partner-built Zoom plugin for Claude, summarizes the lifecycle of a Zoom Video SDK React Native app in six ordered stages:

```
init -> listeners -> join -> helpers -> leave -> cleanup
```

This sequence is the summary it gives for its Lifecycle Workflow page, `concepts/lifecycle-workflow.md`, which is the first entry in the skill's quick links.